Nine tools, served over either stdio or Streamable HTTP, let Claude Code, claude.ai or Claude Desktop operate the Claude Managed Agents that already exist in a workspace. Through them a client lists the agents, starts a session, sends a message and waits for the answer. The tools expose the Managed Agents Sessions API, and the MCP server that provides them is the Managed Agents: MCP Server (TypeScript) project in Anthropic's claude-quickstarts repository.